A beekeeping supply shop has Claude write hive-care tips, and its developer wants to sort failures from most specific to most general before writing any handlers. Guessing from class names has led to overlapping branches.

The Anthropic TypeScript SDK arranges its error classes in a hierarchy that gives the order. `AnthropicError` sits at the top as the parent class of `Anthropic.APIError`. Subclasses of `Anthropic.APIError` are thrown when the SDK can't connect to the Claude API and when the API returns a 4xx or 5xx response. Among the narrower classes, `APIConnectionTimeoutError` is a subclass of `APIConnectionError`.

A check for a parent class also matches its children, so the shop tests narrow classes first. The branch for `APIConnectionTimeoutError` goes ahead of `APIConnectionError`, and the branch for `APIError` goes ahead of `AnthropicError`. Reversing either pair would leave the narrower branch unreachable.